**Which host a Claude Code issue link points to**

*Claude mentioned an issue from an open-source project on GitHub, but clicking it sent me to gitlab.com. Shouldn't Claude Code link to wherever that project is hosted?*

Claude Code chooses the host differently. It builds the link for the host of the repository it identifies from your git remote, not for the repository that the reference names. If you're working in a repository whose remote is on gitlab.com, every linked `owner/repo#123` goes to `https://gitlab.com/owner/repo/-/issues/123`, even when that project lives elsewhere.

With a remote on github.com or a GitHub Enterprise host, the link is `https://<host>/owner/repo/issues/123`. With a remote on bitbucket.org, codeberg.org, or gitea.com, there is no link. For an issue hosted somewhere other than your own repository's host, open it on its real host yourself.